Links marked `target="_blank"` and calls to `window.open` need a URL policy when Zoom Virtual Agent is integrated into an Android or iOS app. Confirming that the app has implemented such a policy is one item on a checklist from the partner-built Zoom plugin in Anthropic's anthropics/knowledge-work-plugins repository. The item is in step 4, "Native Bridge (Android/iOS)", of the plugin's Virtual Agent 5-Minute Runbook.